**Claude Models on Google Cloud (Anthropic managed) versus the other two advisor platforms**

On Claude Models on Google Cloud (Anthropic managed), the advisor tool appears under one API, the Messages API, with beta status. The tool lets an executor model consult a higher-intelligence advisor model mid-generation. Both other platforms that carry it, the Claude API and Claude Platform on AWS, list a Managed Agents option in beta as well as the Messages API. The Google Cloud platform has no Managed Agents listing for the advisor.